The SDK worker is the prebuilt option to choose when a self-hosted sandbox in Claude Managed Agents (beta) has to serve custom tools, which are tools implemented in your own code. Its prebuilt alternative, the `ant` CLI worker, gives you no means of registering such an implementation. Placement matters in one deployment style: under the sandbox-per-session pattern, run the SDK worker inside the sandbox.